Policies on Claude Platform on AWS often name a single workspace through an ARN of this form:

```text
arn:aws:aws-external-anthropic:{region}:{account-id}:workspace/{workspace-id}
```

That approach does not work for actions that belong to the account instead of a workspace. User profile actions are not granted by such a statement, and the ARN has no effect on external encryption key actions or on `ListComplianceActivities`. Safety Cases actions cannot be confined to one workspace or region either. Like `ListWorkspaces`, each of these groups is account-scoped and is written with `Resource: "*"`.